After switching on step-by-step reasoning for her tutoring app, Aiko notices that long lessons carry more and more tokens of Claude's earlier reasoning. She has started writing a function to strip it out of the message history by hand.

The Claude API has a context editing strategy for this job: `clear_thinking_20251015`. With extended thinking, thinking blocks accumulate and consume tokens, and this strategy clears them automatically. According to the Claude Cookbook memory tutorial (for Claude Sonnet 4.6, dated May 22, 2025), it requires thinking to be enabled in the same API call, and context management was in beta.

In the Python SDK, Aiko passes these arguments to `client.beta.messages.create`:

```python
betas=["context-management-2025-06-27"],
thinking={"type": "enabled", "budget_tokens": 10000},
context_management={
    "edits": [
        {"type": "clear_thinking_20251015",
         "keep": {"type": "thinking_turns", "value": 1}}
    ]
},
```

This configuration retains only the last turn's thinking.